`sso_enabled` is an example of an automatic control in Security posture, the claude.ai page that compares Claude settings with Anthropic's recommended security controls. For this kind of control, an automatic check compares the current value with the recommended value, and the check decides the result. There is one exception: the check is not the deciding factor when an attestation, meaning a person's recorded statement about the control, is in effect.